A municipal transit team already runs Keycloak, the open-source authorization server, and wants it to issue tokens to route-planning agents from a self-hosted Claude Managed Agents deployment. Going through the requirements, the developer finds three checks that Keycloak can't perform.

The agents authenticate with workload authorization grants, signed JWTs that the deployment trades for access tokens. Normally an authorization server that can't make every check shouldn't accept them. Keycloak lacks the `typ`, `agent_id`, and `resource` checks, but it is the one exception to that rule.

A dedicated procedure, "Set up Keycloak for workload authorization grants," makes up for the missing checks. It replaces steps 1 to 6 of the general procedure for trusting a deployment, which run from getting the issuer URL and keys through registering a client. Step 7 remains: giving the operator the exact issuer URL, token endpoint, scope names, and any client ID.